When a developer wants a Claude Agent SDK agent to answer from the summary in its CLAUDE.md memory file and leave detailed data files such as CSVs aside, having the file loaded may not be enough, since the agent may prefer granular data. The Claude Cookbook's chief of staff tutorial, published September 12, 2025 and running `claude-opus-5-5` in Python, recommends saying so explicitly in the prompt, for instance by asking for "high-level financial numbers from context".